**I heard a VC fund is using Claude Cowork in its investment workflow. So at Airtree the AI is taking over the investment judgment?**

No. Airtree Partner Jackie Vullinghs told Anthropic that the judgment, conviction, and founder relationships that define great venture investing will always be human. Claude Cowork had the most impact on tasks with a narrow, explicit scope that the firm does routinely, such as meeting preparation. Vullinghs's reasoning was that knowledge work consumes most of an investor's week, and every hour spent on research and preparation is an hour not spent with a founder. In Vullinghs's words, "The value of AI in a workflow like ours isn't replacing judgment; it's in protecting the time and space for it."